`read`, `glob` and `grep` in the Claude Managed Agents (beta) agent toolset read sandbox files and change nothing, so their recommended permission policy is `always_allow`. For `bash`, `write` and `edit`, the recommendation is `auto`, under which the server evaluates each call. These need an explicit setting because the toolset default, `always_allow`, runs every call without approval. Switch any of the three to `always_ask`, which holds calls for approval, if its changes outside the sandbox cannot be undone. Use `always_ask` on `bash` if you relay end-user text.